**Questions an engineering manager might ask about Claude Code**

*What does it cost to give a team Claude Code?*
Anthropic includes Claude Code, its coding agent, with the Claude Team plan, which is priced from $20 per seat per month, billed annually and before applicable tax. Additional usage is available at standard API rates, and seats are managed on a self-serve basis. Usage limits apply, and Anthropic can change prices and plans at its discretion.

*What else comes with the Team plan?*
Alongside Claude Code it has Code Review, scheduled tasks (beta) and contribution metrics (beta). The plan also covers Claude Cowork, Artifacts, Claude Tag, Microsoft 365 and enterprise search. For administration there are SSO, central billing, admin controls, mixed seat types and up to $500 a month in pooled API credits.

*How can I tell what the team produces with it?*
Contribution metrics (beta) is a single dashboard of usage patterns and productivity gains. It includes the pull requests and committed code that were written with Claude Code's help.

*Can it follow our conventions?*
Yes, through CLAUDE.md files, which Claude Code references automatically. Files deployed to system directories carry company-wide standards. A repository-specific file holds that project's architecture and contribution guidelines.

*Can repeated work run without someone starting it?*
A beta feature handles recurring work. Someone saves a prompt, repositories and plugins once, and Claude Code runs them in the cloud. Three things can start a run: a schedule, an API call, or a GitHub event firing.

*Can an engineer step into one of those runs?*
Each run is a full session, so it can be opened, followed and steered.